A warehouse operations lead has spent twenty minutes talking through a returns process with Claude. The steps are clear now, and she wants them as a picture her team can look at, without redrawing everything by hand from the chat.

The Lucid connector addresses this. It appears in the Claude marketplace under the tagline "Ideate, diagram, and align teams," and it lets a user have Claude generate foundational Lucidchart diagrams directly from the conversation. The word "foundational" is the listing's own. Because the diagram is generated from the conversation, the returns steps she has already described to Claude are the material for it. To set it up, she opens the Lucid listing in the Claude marketplace and selects "Add to Claude," then asks for the returns process as a Lucidchart diagram.